# Audit findings: the "ask a manager" tool in a Managed Agents purchasing agent

**Scope.** A Claude Managed Agents session created with async tools (the agent continues while tool calls are open) on a self-hosted worker. It has two custom tools, `ask_manager` and `place_order`. "Script" means a script that the agent starts and that makes tool calls.

**Finding 1: the question doesn't gate the order.** While `ask_manager` waits for a person, only that call is held. The agent's other work goes on, and it can call `place_order` or find another route to the same goal. *Fix:* set `always_ask` on `place_order`, or check the approval inside the code that places the order.

**Finding 2: a result is treated as consent.** The client reads any `user.custom_tool_result` for `ask_manager` as the manager's answer. The server writes that event as an error result when it closes a call, and a script can send one when its calls can use a credential the API accepts for that. A result that shows up before the client sends its own is not the client's, and the call ID doesn't reveal who wrote a later one. *Fix:* keep the approval in the client's own record.

**Finding 3: credentials are within reach.** A Developer API key or a Claude API access token lets a script confirm its own call, and so do the worker's AWS or Google Cloud credentials. *Fix:* give the agent neither key nor token, and run tool calls where the cloud credentials and the cloud metadata server are unreachable.

**Finding 4: the kill switch is weak.** Operators remove `place_order` from the primary thread's agent to block an order. The server then closes the waiting call with an error result and ignores a later answer, but the script continues, and a self-hosted worker can still run the closed call.